After her team let their Claude-based booking assistant look up availability through functions, finance analyst Ruth saw token counts rise and suspected a surcharge. The feature is tool use, and it has no separate price scheme. The evaluation answers in the Claude Cookbook guide "Retrieval augmented generation" (July 2, 2024) state that tool use requests are priced the same way as regular Claude API requests.

The total still grows because tool use adds tokens from four places:

- the `tools` parameter
- tool use content blocks
- tool result content blocks
- a special system prompt

These tokens are added to the normal input and output tokens to calculate the cost of the request. When Ruth forecasts spending, she should count all four sources along with the user's message and Claude's reply.